**Q: My Python loop over a Claude Managed Agents event stream only exits when the session goes idle for the one stop reason I expect. A reviewer says it could hang. Are they right?**

Yes. Break on `session.status_idle` for any idle reason, without filtering on `stop_reason`. A session can go idle with a `stop_reason` you didn't plan for, such as `requires_action`, and a loop that ignores it can hang. The loop should also exit on `session.status_terminated`:

```python
for event in stream:
    if event.type == "session.status_idle":
        break
    elif event.type == "session.status_terminated":
        break
```

In this snippet, `stream` comes from `with client.beta.sessions.events.stream(session_id) as stream:` in the Anthropic Python SDK. Claude Managed Agents was in public beta as of April 2026, so the API may change.